**The `scope` parameter on a 403 challenge**

The `scope` parameter in an MCP server's `403` `WWW-Authenticate: Bearer error="insufficient_scope"` challenge tells Claude which scopes to request when it re-authorizes a user, a process called step-up. It should name every scope the user still needs together with the newly required ones, and not only the one that is missing. Scopes that a user picked up in an earlier step-up aren't reliably carried forward into the next. Listing them all is the MCP specification's recommended approach, and it removes any dependence on the client remembering the rest.